Retired teacher Ingrid let Claude help sort her Outlook.com mail and OneDrive photos folder. At first she only wants it to stop looking through her email. A month later she wants the link gone entirely.

The Microsoft 365 connector supports both choices. She can block individual tools, such as email search, and leave the rest in place, or she can disconnect the connector altogether. Because hers is a personal Microsoft account, the kind supported on Free, Pro, Max, and Ultra plans, disconnecting isn't the last step. The permission she gave Claude stays active in her Microsoft account until she removes it there, at account.microsoft.com/privacy/app-access. To end the link fully, Ingrid disconnects in Claude and then removes the permission on that Microsoft page.